A conversation can lose its earlier reasoning silently when its model changes. Suppose a Messages API conversation running on Claude Fable 5.2 is switched back to Claude Fable 5.1: the reasoning is dropped, and no error signals the loss. Because only some switches behave this way, each planned move to or from Claude Fable 5.2 or Claude Mythos 5.2 should be checked in advance. The topic is called preserved thinking across models.